# How to recover from `schema_enforcement_failed` on the Claude API

On models later than Claude 5.5, a structured outputs request (one that constrains JSON output or strict tool input to a schema) can end with `stop_reason: "schema_enforcement_failed"`. This marks the rare response that doesn't match the schema. The Claude SDK doesn't retry at this stop reason, so recovery belongs in your application. Work through four steps.

1. **Throw the response away.** Run none of its tool calls, and don't add it to the conversation history.
2. **Resend from your own code.** Nothing is invalid about the request, so another attempt can succeed. If you use a message thread, send the retry in a new create request. Keep in mind that server tools might have run during the first attempt and can run again during the second.
3. **After a second failure, compare prompt and schema.** Check that both ask for the same keys and the same values. A prompt that asks for `full_name` while the schema requires `name` is the kind of disagreement to look for.
4. **If the two agree, hand the request off.** Log it or route it to a person, and don't drop it. More attempts might not help in two situations: the input lacks a value that the schema requires, or the input is a case that the schema can't express.

The sequence moves from an automatic fix to a manual one. One retry addresses a failure on a valid request, the comparison addresses a mismatch in your own instructions, and the handoff covers inputs that don't fit the schema.